A travel agent's background assistant is ready to book a flight but needs a yes from the client, who may not respond for hours. The builder doesn't want everything else to stall meanwhile.

In Claude Code, a hook can defer a tool call and wait for additional input from the user. Anthropic's guide "Building always-on agents" applies the same pattern. When a call is deferred, the run ends and the session (the transcript) is saved mid-call. The request is shown to the user, for example through an interactive card built with MCP Apps. The answer comes back as an event in the inbox, the durable list that all event sources write to. That event starts a new run, which resumes the saved session with the user's input.

While the call waits, the worker that starts runs can pick up other events, so the agent isn't blocked.